**Auditing memory deletions before allowing them**

Before letting a self-hosted Claude Managed Agents (beta) worker remove files from a memory store, you can see which removals it would make. One delete-propagation mode applies checks identical to those of the default `"enabled"` mode and reports the would-be deletions in the log while deleting nothing. In the Python SDK, select it by passing `memory_sync_deletions="log_only"` to `EnvironmentWorker`.